**Q: I assumed Claude for Legal would have one command for vendor contracts and a different one for NDAs. Is that how it's set up?**

No, one command covers both. In Anthropic's Claude for Legal repository (anthropics/claude-for-legal), the `commercial-legal` plugin lists two named agents under the same slash command:

```
/commercial-legal:review
```

The Vendor Agreement Reviewer checks a vendor MSA (master services agreement) against your team's playbook and produces a redline memo. The NDA Triager sorts inbound non-disclosure agreements into GREEN, YELLOW or RED, so that only the hard ones reach a lawyer's desk. Anthropic describes every output of these plugins as a draft for attorney review, so the redline memo and the triage result are not legal advice or a legal conclusion.